# Code review: a script that pages through tunnel certificates

A pull request adds a new Bash script that lists the certificates registered on an MCP tunnel through Anthropic's Admin API beta. The author plans to wrap this call in a loop that feeds `next_page` back into `page`:

```bash
curl "https://api.anthropic.com/v1/organizations/tunnels/$TUNNEL_NAME/certificates?limit=5000&page=$CURSOR" \
    -H 'anthropic-beta: mcp-tunnels-2026-05-19' \
    -H "Authorization: Bearer $ANTHROPIC_API_KEY"
```

**Blocking: wrong endpoint for new code.** List Tunnel Certificates on the Admin API is deprecated and will be removed after a migration window. A new integration belongs on `/v1/tunnels` in the Claude API, with `anthropic-beta: mcp-tunnels-2026-06-22` and a WIF token carrying `workspace:manage_tunnels`. The remaining comments describe the deprecated endpoint as the script calls it.

**The path variable is misleading.** `$TUNNEL_NAME` suggests a label, but the single path parameter, `tunnel_id`, is the tunnel's ID as a string, for example `tnl_01Hx9Kp2RtQvMn3sWbYdLcF8`. Rename the variable to `TUNNEL_ID`.

**`limit=5000` is out of range.** The parameter sets the maximum number of certificates returned and runs from 1 to 1000. It is optional and falls back to 20.

**The loop is unnecessary.** An optional `page` string parameter exists, and the response includes `next_page`, an opaque cursor that is `null` when nothing further remains. Still, a tunnel has no more than two active certificates, and for that reason this list is not paginated. Drop `page` and the loop.

**Parsing.** Read results from `data`, which is an array of `BetaOrganizationTunnelCertificate` objects, and not from the top level of the response.